Restaurant owners complain that publishing a menu takes too long on a food-delivery platform. The publish step validates prices, asks Claude to polish dish names and saves the result. The developer wants the Claude work shown inside the publish step's timeline instead of lining up separate records by clock time.

OpenTelemetry represents each operation as a span, and spans nest into a trace. Claude API spans connect to an application's own traces when the Anthropic SDK is called from inside one of the application's spans. The result has three levels: the application's span contains the SDK span, which contains the API span.

```python
from opentelemetry import trace

tracer = trace.get_tracer("my-service")

with tracer.start_as_current_span("publish_menu"):
    message = client.messages.create(
        model="claude-opus-5-6",
        max_tokens=1024,
        messages=[{"role": "user", "content": "Polish these dish names: ..."}],
    )
```

This Python example assumes that `client` is an `Anthropic()` client and that a tracer provider was registered before the call.